On a Claude Code version that has an organization's in-app cloud provider sign-in, one combination of Enterprise Admin Console settings leaves model requests signed by the developer's own credentials, provided **Credential kind** stays unchanged. The sign-in flow must be `broker`, which refers to the OS identity broker that Claude Code in the terminal can't use, and browser sign-in must not be allowed in its place. The switch that controls the second part, and that is off in this case, is **Allow Claude Code to sign in with the browser instead of the Entra broker**.